**I'm fairly new to Managed Agents and I've just set up a deployment. I think there's a call in the beta Deployments API that makes it run immediately. Am I remembering that correctly?**

You are. The beta Deployments API in the Claude API has an endpoint named "Run Deployment Now", and you reach it by POSTing to the deployment's path with `/run` on the end:

```
POST /v1/deployments/{deployment_id}/run
```

Put your deployment's ID where `{deployment_id}` appears. The last segment is simply `run`, even though the operation's name includes the word "Now". It is one of four action endpoints on an individual deployment, alongside `/archive`, `/pause` and `/unpause`, and all four use POST.